**Q: What does a triage reference in oncall-kit look like? I want to know the layout before drafting one.**

The fictional card-declines reference in anthropics/oncall-kit (`examples/run1-webshop/references-card-declines.md`) has five parts, in this order:

1. Symptoms
2. First checks (in order)
3. Correlation table
4. Known causes
5. Escalation

The correlation table has four columns: "If you see", "And", "It usually means" and "Then". Every row ends with a note giving how often the pattern appeared and which incidents support it, for example "seen 3×: INC-315, 329, 351". Known causes is only a pointer to a tag in `lessons.md`, which in this example is `#card-declines` with 14 entries. All of these counts and IDs are sample data.